`batch_correction_sysvi.md` is a reference file in the scvi-tools skill of Anthropic's bio-research plugin, kept in the GitHub repository anthropics/knowledge-work-plugins at `bio-research/skills/scvi-tools/references/batch_correction_sysvi.md`. Its title is "Advanced Batch Correction with sysVI". The file covers system-level batch correction with sysVI (System Variational Inference), a method designed for integrating data across major technological or study differences.